# Troubleshooting: A Delete RBAC Group Call Fails

**Applies to:** the Claude API's beta endpoint `DELETE /v1/organizations/rbac_groups/{rbac_group_id}`, which deletes an RBAC Group.

**Symptom:** the request comes back with an error status, and no deletion result is returned.

**Check the organization type.** Access to the RBAC Groups API is limited to Claude Enterprise organizations. If your organization is not one, this endpoint is unavailable to you.

**Check the group's origin.** A group with source type `"scim"` was provisioned by an identity provider. The API does not delete such groups while a directory is connected.

**Look for an endpoint-specific code.** Open the response body and read the value at `error.details.error_code`. Three codes belong to this endpoint:

| HTTP status | `error.details.error_code` |
|---|---|
| 400 | `rbac_group_grants_owner_access` |
| 400 | `rbac_group_owner_access_unconfirmed` |
| 403 | `sandbox_egress_restricted` |

Because two codes share status 400, the status alone does not reveal which of them occurred. The string in the body separates `rbac_group_grants_owner_access` from `rbac_group_owner_access_unconfirmed`. Status 403 has one endpoint-specific code, `sandbox_egress_restricted`.

**If none of the three codes appears:** the failure may be one of the general HTTP errors, which any Claude API method can return in addition to its own codes. A 400 or 403 from this endpoint should therefore be matched to a code by reading the body, without assuming the code from the status number.